**Ruby dev here, teammates on TypeScript and Python. Which class do we import for the `auto` permission policy in Claude Managed Agents?**

None is needed in those three SDKs. The `auto` policy, under which the server evaluates each tool call, is passed as plain untyped data with the same shape as the JSON: a hash in Ruby, an object literal in TypeScript and a dict in Python.

```json
{ "permission_policy": { "type": "auto" } }
```

Your teammates may see one snag. Python and TypeScript type-check `{"type": "auto"}` only from the SDK release that adds it, so an earlier release can flag the value during type checking. The wire API accepts it regardless of what the type checker reports.